An "Eligible" zero data retention (ZDR) status does not apply identically to every model and version of Claude's URL retrieval. On the model side, Covered Models come with restrictions. On the version side, the dividing line is dynamic filtering, where Claude filters fetched pages with code: versions of the web fetch tool that use it, starting at `web_fetch_20260209`, are by default ineligible for Legacy ZDR and EFS ZDR. That default exclusion does not reach the basic `web_fetch_20250910`.